**Q: Am I right that the Meeting.ai plugin for Claude comes with four skills?**

Yes. The Meeting.ai listing in the Claude marketplace names four included skills under "What's included": meeting-ai-edit-notes, meeting-ai-overview, meeting-ai-record-meeting, and meeting-ai-setup. Each one comes with a description of when it should be used. In brief, meeting-ai-edit-notes handles rewriting and combining notes, while meeting-ai-overview answers questions about Meeting.ai and a user's meetings. Recording and transcription belong to meeting-ai-record-meeting, and connecting or signing in to Meeting.ai belongs to meeting-ai-setup.